**Turning a file ID into a local file with Python**

A file ID taken from an Agent Skills response becomes a file on disk through two Claude Python SDK calls, one that fetches the content from the Files API and one that writes it out. Confirm first that the Messages API response actually yielded an ID. With `client` set up and `output_path` pointing to the destination:

```python
if file_id:
    file_content = client.files.download(file_id=file_id)
    file_content.write_to_file(output_path)
    print(f"Presentation saved to {output_path}")
```

The fetching call is `client.files.download(file_id=file_id)`, and the saving call is `file_content.write_to_file(output_path)`.